**What separates `failed` from `unknown` in MCP tasks?**

*I read `failed` as "my tool's logic went wrong" and `unknown` as "still figuring it out, check back later." Is that how SEP-1686 means them?*

Neither reading matches the definitions. SEP-1686, the Model Context Protocol Tasks proposal created 2025-10-20, defines `failed` as an error in the task lifecycle itself, unrelated to the logic of the associated request. `unknown` is not a temporary state: it is a terminal fallback for unexpected error conditions in which the receiver (the party handling the task) cannot determine the task's actual state. Once a task has either status, it MUST NOT move to another. Receivers SHOULD prefer `failed` with an error message over `unknown` when possible. These definitions are from the historical record of the experimental feature in the `2025-11-25` specification.